One evening a game studio's community manager sits at her desk watching Claude build a teaser; another night the session wakes up and continues while she is away. The QuickDesign skill, from the anthropics/claude-plugins-community repository, treats these two cases differently at the point where a banana edit (the Nano Banana reference image) is ready to feed Seedance R2V, the paid reference-to-video render.

If the edit looks good and the user is paying attention in an active session, one short turn for approval is fine. If the session is autonomous or wakeup-driven, the skill tells Claude to leave the Seedance launch for the next turn, after an explicit signal from the user. The approval step exists because, by the skill's figures, a wrong reference that goes through Seedance costs 50× more than one caught at the edit.